**Support reply: "Do I need the computer-use beta header to send bash output back?"**

Thanks for sharing your request. It declares `bash_20241022`, which is the wrong version for a new integration. That older version of Claude's bash tool works with just one model, the October 2024 Claude Sonnet 3.5, which has been retired. It also demands the header `anthropic-beta: computer-use-2024-10-22`, and the SDK offers it nowhere except the beta namespace.

Switch the type to `bash_20250124`. The current version takes no beta header, and it is accepted by every model from Claude Sonnet 3.7 (also retired) onward, so whichever current Claude model you pick will work.

Here is a follow-up request in the Python SDK that returns a command's output to `claude-opus-5-6`:

```python
client = anthropic.Anthropic()

response = client.messages.create(
    model="claude-opus-5-6",
    max_tokens=1024,
    tools=[{"type": "bash_20250124", "name": "bash"}],
    messages=[
        {"role": "user", "content": "List all Python files in the current directory."},
        {
            "role": "assistant",
            "content": [
                {
                    "type": "tool_use",
                    "id": "toolu_01A09q90qw90lq917835lq9",
                    "name": "bash",
                    "input": {"command": "ls *.py"},
                }
            ],
        },
        {
            "role": "user",
            "content": [
                {
                    "type": "tool_result",
                    "tool_use_id": "toolu_01A09q90qw90lq917835lq9",
                    "content": "analysis.py\nprocess_data.py\n",
                }
            ],
        },
    ],
)
```

Three details deserve a check in your own code. The request continues the same conversation, so the original question and Claude's `tool_use` block (its request to run `ls *.py`) both appear before the result. The `tool_use_id` in the `tool_result` matches the `id` of that block. Finally, the `tools` list is still present even though this turn only delivers output.